A newsroom developer, Elena, connected her Zoom Team Chat bot to a language model that drafts headlines. Whenever the model takes a while, Zoom's requests to her server time out.

Zoom expects a 200 response to a webhook within 3 seconds, according to the Team Chat webhook guide in the partner-built Zoom plugin from Anthropic's knowledge-work-plugins repository. Awaiting a slow LLM call before responding blocks that response and may time out. The guide's order is to verify the signature, respond immediately, and then process the event asynchronously, meaning after the reply has gone back to Zoom.

```javascript
// ✅ GOOD - Respond immediately, process async
app.post('/webhook', (req, res) => {
  verifyZoomWebhookSignature(req);
  
  // Respond immediately
  res.status(200).json({ success: true });
  
  // Process asynchronously
  processWebhookAsync(req.body);
});

// ❌ BAD - Slow processing blocks response
app.post('/webhook', async (req, res) => {
  await slowLLMCall();  // May timeout!
  res.status(200).json({ success: true });
});
```

Elena moves her headline drafting into the asynchronous step.